**Session names and short identifiers as message addresses**

A session name is the address Claude uses in Claude Code cross-session messaging, and it is sufficient when exactly one live session answers to it: Claude Code delivers the message on the name alone. A short identifier supplements the name in two situations, namely when several sessions share the name and when Claude Code couldn't check everywhere your sessions run. Claude then adds the identifier to each row of its listing and uses it in the address.